# Walkthrough: from a JWT header to a verified signature

Your OAuth authorization server has just received a workload authorization grant, the short-lived JWT with which an agent in Claude Managed Agents asks for an access token to your MCP server. The feature is in beta and available by request. Decoding the header gives:

```json
{
  "alg": "ES256",
  "typ": "oauth-wag+jwt",
  "kid": "key-..."
}
```

`kid` says which key signed the grant, but you don't go looking for that key yet.

**Gate: is the issuer known?** Compare `iss` with the customer issuers that you stored. A customer issuer is the Anthropic URL that identifies the organization running the agents. Without an exact match, stop here and fetch no keys for that URL.

**Step 1: read the discovery document.** It lives at `/.well-known/openid-configuration` under the matched URL:

```text
https://identity.anthropic.com/issuers/iss_abcdefghijklmnopqrstuv/.well-known/openid-configuration
```

**Step 2: compare.** The document's `issuer` value has to equal the customer issuer URL.

**Step 3: download.** Fetch the keys from the address in `jwks_uri`.

**Select and verify.** Pick the key that `kid` identifies. The grant's `alg` must equal that key's `alg`, currently `ES256`. Never accept `none` or an HMAC algorithm. Confirm too that `typ` is `oauth-wag+jwt`.

**If `kid` isn't in your copy of the keys:** Anthropic rotates signing keys, so refresh the key set when this happens. Refresh it on a regular schedule as well.

Once the signature holds, move on to the claim checks. The payload might contain claims that your code has never seen; ignore them rather than rejecting the grant. These rules cover Claude Managed Agents only, because Claude Tag's tokens use a different format.